A developer automating checks on a point-of-sale desktop app is drafting the declaration that lets Claude control the screen. She starts typing a name and the monitor's width and height, and she also wonders how to stop Claude from using certain actions.

The computer use toolset in the Claude API, which lets Claude operate a desktop through screenshots and mouse and keyboard actions, needs less than she expects:

```json
{
  "tools": [{ "type": "computer_toolset_20260801" }]
}
```

The `computer_toolset_20260801` entry takes no `name` and no display dimensions. Coordinates are expressed in the pixel space of the screenshots that her application returns, so a position Claude gives refers to pixels in those images. To restrict behavior, she turns individual actions off through the entry's `configs` field.